The Service Specific Terms, at https://www.anthropic.com/legal/service-specific-terms, are one of two things under which Claude Platform OAuth is provided. The other is the developer's agreement with Anthropic, of which the Commercial Terms of Service (https://www.anthropic.com/legal/commercial-terms) are an example. Claude Platform OAuth is offered this way as a Beta Service, meaning prerelease software that can change during the beta and might not be suitable for production use.